Hannah, a copywriter at a furniture retailer, has a campaign due Friday. Her company's admin manages plugins for Claude, and the marketing add-on a friend recommended isn't available to her yet. She wonders whether she has to wait.

She doesn't. The Marketing plugin is a useful head start in Claude Cowork: it ships with /draft-content and other content-production skills, already structured to write from a brief and hold a voice guide. Adding it is optional, though. Hannah can skip that step, point Claude at a folder holding her brief, brand guidelines and best past pieces, and send the prompt, which works without the plugin:

```
Draft the content set for this campaign: a blog post, landing page copy, a three-email sequence, and ad copy in three lengths. Hold our voice and the approved messaging exactly, and note anywhere the brief was thin so I know what to fill.
```